An engineer tuning a Claude log-summarising tool plans to let improvement rounds run overnight. He assumes that because he approved the test code once, nothing that executes can change unnoticed, including installed packages.

The harness-integrity sha in the claude-api skill's `runner-scaffold.mjs` promises less than that. Recorded when the user passes `--approve-harness`, it is a change detector for the files it digests: the runner, any lockfile beside it or in the directory it is run from, and `_state.json.harness_paths`. It does not cover `node_modules/` or anything not listed in `harness_paths`.

His overnight plan is the hillclimb loop, which runs repeated rounds of changing and re-evaluating the app. When that loop allowlists the runner command for unattended rounds, the allowlist entry is the security boundary. He should review that entry with care and treat the sha only as change detection.